A developer's tool loop on the Claude Messages API can run correctly and still show three kinds of misuse: Claude picks the wrong tool, it makes three tool calls for one fact, or it sends `0142` to code that expects `MEG-2026-0142`. Troubleshooting these symptoms starts from what Claude can actually see. Claude has no access to the function behind a tool, only to the text that defines the tool and to the results handed back. The first thing to inspect is therefore the tool definition, the JSON block that tells Claude the tool exists.